**Q: We bought the Marketplace subscription yesterday. Can developers start calling Claude Models on Google Cloud (Anthropic managed) now, or is that only part of it?**

An active subscription is only one of the prerequisites. The Google Cloud project also needs an Anthropic organization whose setup is complete. Next comes the identity that makes the calls, whether that's a developer's account or a service account. It must hold the `roles/claude.user` role, granted on the project, and it must have Application Default Credentials. Finally, whoever writes the calling code has to know two identifiers: the project ID and the workspace ID, which starts with `wrkspc_` and is found at **Settings > Workspaces** in the Claude Console. Developers working locally also need the gcloud CLI installed.